Missing signposts is the last of the seven anti-patterns in the presentation guide of Anthropic's math-olympiad skill. It describes a page of computation that has no markers such as "we are reduced to" or "it suffices to show". The guide counts this as a flaw because the reader shouldn't have to reverse-engineer the proof's strategy, and the presentation agent, which rewrites verified proofs for clarity, is told to flag and fix it.